An IT administrator at a university is preparing a lab laptop for a visually impaired student who will use Claude Code from the command line. She needs to know which release to install and what her choices are for switching on output that assistive software reads well.

The feature she is after is Claude Code's screen reader mode, which shows plain, sequential, labeled text. It requires Claude Code version 2.1.181 or later, so she should confirm the version first. After that there are three ways to enable it, and they differ in reach:

- The command-line flag in `claude --ax-screen-reader` covers one session.
- The environment variable `CLAUDE_AX_SCREEN_READER=1` covers every session in a terminal.
- The entry `"axScreenReader": true` in `~/.claude/settings.json` makes the mode permanent.